**Discover** is the entry point for deploying a Claude model in the new Microsoft Foundry portal (the **New Foundry** toggle is on). Select it, then **Models** to open the catalog, and pick a model such as `claude-opus-5-6`. Each model has one catalog entry, however many hosting options it supports. On the model card, choose **Deploy**, then **Custom settings**, configure the deployment, and select **Deploy**. Your first Claude deployment adds a step: review the Azure Marketplace terms, select an industry, and select **Agree and Proceed**, which accepts the terms and subscribes you to the Azure Marketplace offer.